**Which setting overrides the endpoint when `ant` is in AWS mode? Our deploy script already exports a base URL and I want to know whether it carries over.**

It doesn't carry over if the script exports `ANTHROPIC_BASE_URL`. That variable and its flag, `--base-url`, are how Anthropic's `ant` CLI normally overrides the host, but neither is used when `ant` (1.42.0 or later, newer for `ant apply`) runs against Claude Platform on AWS. Requests go to the AWS gateway, and a separate pair of settings changes that gateway's URL: the `ANTHROPIC_AWS_BASE_URL` variable or the `--aws-base-url` flag.

```sh
export AWS_REGION="<region>"
export ANTHROPIC_AWS_WORKSPACE_ID="<workspace-id>"
export ANTHROPIC_AWS_BASE_URL="<gateway-url>"
```

`ant beta:worker` doesn't read the AWS settings, so this override has no effect on that command.